After a reorganization, an IT administrator named Tomás hears that two people have lost permissions they held last week, and he has only chat threads to reconstruct what happened. The activity feed in Anthropic's Compliance API, `GET /v1/compliance/activities`, keeps that history. An admin's work on an RBAC (role-based access control) custom role is logged as `rbac_role_created`, `rbac_role_updated` or `rbac_role_deleted`. Giving such a role to a principal is `rbac_role_assigned`, and taking it away is `rbac_role_unassigned`.

```
GET /v1/compliance/activities?activity_types[]=rbac_role_unassigned&activity_types[]=rbac_role_deleted&activity_types[]=role_assignment_revoked
```

Three more types concern roles. `role_assignment_granted` and `role_assignment_revoked` record a role assignment being granted or revoked, and `primary_owner_transferred` records the primary owner role passing to another member of the organization. Tomás starts with the removals, since lost access is the symptom.